**Getting a result dictionary instead of an exception when versioning a skill**

Code that versions a custom skill for Claude can branch on a flag instead of handling exceptions at the call site. A successful upload yields `{"success": True, "version_id": version.id, "created_at": version.created_at}`, and a failed one yields `{"success": False, "error": str(e)}`. The Claude Cookbook's custom skills notebook gets these results by putting `client.skills.versions.create` from the Anthropic Python SDK inside try/except, in a function of its own named `create_skill_version`.

```python
def create_skill_version(client, skill_id, skill_path):
    try:
        version = client.skills.versions.create(skill_id=skill_id, files=files_from_dir(skill_path))
        return {"success": True, "version_id": version.id, "created_at": version.created_at}
    except Exception as e:
        return {"success": False, "error": str(e)}

result = create_skill_version(client, skill_id, skill_path)
if result["success"]:
    print(result["version_id"])
else:
    print(result["error"])
```